**Single-app render sites: `Placed`, `ToolProgress`, `TurnDuration`, `InfoNotice`, `Ask`, `Backdrop`**

`Placed`, `ToolProgress`, `TurnDuration` and `InfoNotice` are Claude Code mod render sites, meaning values of `e.component` in a `ui.render` hook, that render in the Terminal alone. `Ask`, the area above a tool's permission prompt, is also Terminal-only and requires Claude Code v2.1.333 or later. `Backdrop` renders on Desktop and nowhere else.